A scientist is leaving the university to start a biotech company. She must decide what the company will work on first, and she meets investors next month.

Startup founders are one of the audiences of the scientific-problem-selection skill, part of the Bio-Research plugin in Anthropic's knowledge-work-plugins GitHub repository. The skill suggests that founders use it at company inception, for pivot decisions and for investor pitches. Their focus among the nine component skills is Skills 1-4, running from ideation through parameters: Intuition Pumps, Risk Assessment, Optimization Function and Parameter Strategy. To these it adds Skill 8, Integration & Synthesis, for communication; its output is a Project Communication Package. The suggested schedule is 1-2 weeks for initial planning, with the plan revisited quarterly.